The `/resume` picker in Claude Code lists sessions to reopen. Every Claude Code conversation is a session tied to the current directory, so by default the picker shows only the sessions from the current worktree. Keyboard shortcuts inside the picker widen the list to include sessions from other worktrees or from other projects.

```
/resume
```